**Is there any way to get rid of stale tool results in a long Claude API conversation without losing the model's earlier reasoning? Every trim I try on my side seems to count against me.**

Yes: let the server do the clearing. Under preserved thinking, a replayed `thinking` block is checked against the history that came before it, so editing old `tool_result` content in your own code is a history edit (`tool_results_rewritten`).

Server-side context editing is the supported route for clearing results later. Use `clear_tool_uses_20250919`, which requires the beta `context-management-2025-06-27`. Your client keeps sending the tool results as it originally sent them, and context editing handles the clearing. It still helps to bound large outputs before their first send.